A meeting-minutes app offers a model dropdown. Its developer wants to list only the models that can feed the live preview, which displays tool arguments while they are generated.

The preview depends on fine-grained tool streaming in the Claude API: `eager_input_streaming` set to `true` on a user-defined tool, in a streaming request. These models support it:

- Opus: claude-opus-5-6, claude-opus-5-5, claude-opus-5, claude-opus-4-8, claude-opus-4-7, claude-opus-4-6, claude-opus-4-5-20251101
- Sonnet: claude-sonnet-5-6, claude-sonnet-5-5, claude-sonnet-5, claude-sonnet-4-6
- Haiku: claude-haiku-5-5, claude-haiku-4-5-20251001
- Fable: claude-fable-5-2, claude-fable-5-1, claude-fable-5
- Mythos: claude-mythos-5-2, claude-mythos-5-1, claude-mythos-5, claude-mythos-preview

The dropdown can be filtered against these twenty IDs. Whichever model is picked, the input streams without buffering or validation, so the app accumulates the fragments and guards the parse against partial or invalid JSON.